Logging what kind of error hit a request in a Claude message batch requires the errored form of its result. While looping over Message Batches API results in the Anthropic C# SDK, a program can print the request's `CustomID` beside the error type. The type comes from the expression `failed.Error.Error.Type.Raw()`, and the `failed` variable is obtained by calling `item.Result.TryPickErrored(out var failed)`.

```csharp
await foreach (var item in client.Messages.Batches.ResultsStreaming(batch.ID))
{
    if (item.Result.TryPickErrored(out var failed))
    {
        Console.WriteLine($"{item.CustomID}: {failed.Error.Error.Type.Raw()}");
    }
}
```